Turns in self-hosted Claude Managed Agents can outlast the sandbox they began in. On Kubernetes the replacement sandbox usually starts within about 6 minutes, and on Docker Compose within about 2, with the client receiving no event for the handover. The cause on both platforms is the 1-hour limit: a sandbox is stopped after roughly an hour, mid-turn or not, and no setting adjusts that.